Access Transparency has two known gaps on Claude Platform. The feature turns on with Enterprise Frontier Safeguards (EFS) and keeps a record of occasions when Anthropic personnel access covered data. The first gap is a start-up period: for up to 2 hours after it turns on, it might not record anything. The second concerns existing workspaces. If EFS is enabled on one that carries traffic, some requests can stay outside its coverage for as long as they're kept.